A tabletop-miniatures shop has a paint-scheme suggester that calls Claude through AWS with a key in a header. The administrator granted its identity permission to run inference and considered the job finished, and the developer wonders whether switching from a temporary key to a lasting one would change what is required.

The requirement stays the same. Calling Claude in Amazon Bedrock with a bearer token (an Amazon Bedrock API key, used in place of request signing) takes two IAM permissions, for short-term and long-term tokens alike:

```
bedrock-mantle:CallWithBearerToken
bedrock-mantle:CreateInference
```

The shop's identity has only the second, so the administrator adds the first. Both belong on the IAM identity whose permissions the token carries. For a short-term token, that is the identity that generated it. For a long-term token, which AWS recommends only for exploration, it is the IAM user that the token belongs to.